**When an agent uses tools before reading your new message**

You unpause an agent on a self-hosted Claude Managed Agents server, send fresh instructions, and see tool calls that predate any reading of them. This can occur if the session's previous model call failed or returned nothing and the server retried it. Tool results that arrive late or twice are another trigger for a failed call. These are unfinished turns. Either archive the session, or keep your applications and your own workers stopped until the turns are ended.